**`has_more`, `first_id` and `last_id`**

`has_more`, `first_id` and `last_id` are the pagination fields in the Compliance API's Get chat messages response. `has_more` is a boolean, false by default, that tells whether more messages exist beyond the current result set. `last_id` is the cursor for the last message returned, and passing it as the `after_id` query parameter pages forwards. `first_id` is the cursor for the first message returned, and passing it as `before_id` pages backwards. Both cursors are opaque strings (or null). Clients should not parse or interpret them, as the format may change without notice.